YMCA South Australia, a nonprofit social enterprise that runs recreation, aquatics, gymnastics, children's services and allied health programs across more than 65 locations, has formally embedded Claude in its FY27–30 organizational strategy, according to Anthropic's case study of the organization. The same strategy includes a more integrated data foundation. The organization uses Claude through Claude for Nonprofits, after adoption that began with one team member's personal use.